A platform engineer maintains a shared HTTP wrapper that his team uses for all calls to Anthropic. He is adding a function that removes a credential from a Claude Tag Bundle and needs to know which version and beta headers the wrapper should let through.

For the beta Delete Bundle Credential endpoint of the Claude API (`DELETE /v1/organizations/claude_tag/bundles/{bundle_id}/credentials/{credential_id}`), two headers are listed, and both are optional. `anthropic-version` is a string. `anthropic-beta` is an array of `AnthropicBeta` values. Anthropic's curl example for the endpoint sends them like this:

```bash
-H 'anthropic-version: 2026-10-21' \
-H 'anthropic-beta: experimental-claude-tag-2026-10-21'
```

He can set his function to send those two values so that it matches the example. That example also passes the API key in a third header, `Authorization: Bearer $ANTHROPIC_API_KEY`.